Relaying traffic without being able to read it is the property solstone claims for the service that gives Claude a way to reach a user's journal. That service provides the journal, which sits on the user's own computer, with an address reachable by Claude, and it is paid. Its name is solstone.me, and the solstone connector for Claude relies on it.